**Dependency map: what each step of tagging a project needs**

Getting a claude.ai project's usage counted under a value such as `CC-4410` takes four steps with Claude Enterprise project tags (beta). Each step relies on something produced earlier, either by a person or by a previous Admin API response.

**Supplied by people beforehand**

In an organization with access to project tags, an organization owner creates the tag key (the reporting category, for example `cost_code`) at https://claude.ai/admin-settings/tags, under **Organization settings**. The primary owner creates the Enterprise Admin API key, in claude.ai, in the organization where the projects are.

**The four steps**

1. **Look up the tag key.** This yields a `project_tag_key` object. Three of its fields feed the later steps: `key`, `id` and `allow_any_value`.
2. **Add the value, if the tag key needs it.** `allow_any_value` shows which values a project can take, and so whether yours must be on the tag key's list. The request that adds a value is sent with the tag key's `id`. Everyone in the organization can see tag key names and values, so keep sensitive information out of them.
3. **Find the project's ID.** When the Analytics API is the source, the Admin API key needs the `read:analytics` scope. That dependency reaches back to key creation, since an existing Admin API key can't gain a scope.
4. **Set the tag.** This request takes the tag key's name from `key`, not its `id`. Removing a project's tags uses the name as well.

After step 4, reports count the project's usage under that value.